**Q: I read that Magnific's agent finishes about 90% of tasks end to end since moving to Claude. Correct?**

No, that mixes up two measures. In Magnific's first evaluation round after switching its creative agent to Claude, the share of multi-step tasks completed fully end to end rose from 18% to 45%, which is 2.5x more. The figure near 90% is the average share of steps completed, which rose from 77% to 91%. A third measure, the share of tasks where the user got what they wanted, rose from 68% to 82%. All three results come from Magnific's own evaluations and refer to that first round after the switch.